**Troubleshooting: access and sharing in classic Claude projects (Team and Enterprise plans)**

**A colleague shared a project with me and I can't find it.**
Open the "Shared with me" tab, which lists projects others have shared with you. Claude also sends an email notification when someone shares a project. If a project you used to have is gone, one possibility is that its creator removed your access, since creators can modify permissions or remove access as needed.

**A project everyone could open has vanished for me.**
An owner may have turned off "Public projects" for the organization. That change makes existing public projects private, and anyone whose access came only from the project being public loses it.

**Sharing was turned back on, but the project is still private.**
This is expected. Projects made private this way stay private when sharing is re-enabled.

**I can't add a new person or group to my project.**
Owners can turn off project sharing for the whole organization, or for specific roles on Enterprise plans. While it is off, users can't share with new users or groups, though people and groups already added keep their access. Turning off "Share projects" turns off "Public projects" too.

**I have no option to share with the whole organization.**
When an Owner or Primary Owner disables public projects, organization-wide sharing is disabled both during project creation and afterward. The other two sharing routes are adding specific members by email and adding many at once from an email list; these work as long as project sharing itself is on for you.